Among the compliance routes on Claude Platform on AWS, only `GET /v1/compliance/activities` has an IAM action that a `List*` wildcard matches, namely `ListComplianceActivities`. Review reads under `/v1/compliance/review` use the verb `Reveal` instead of `Get` or `List`: `GET /cases` and `GET /cases/{id}` share `RevealAccountComplianceReviewCases`, `GET /notices` takes `RevealAccountComplianceReviewNotices`, and `GET /items/{id}` takes `RevealAccountComplianceReviewItem`. Answering a case through `POST /cases/{id}/respond` takes `RespondToAccountComplianceReviewCase`. CloudTrail puts every one of these `aws-external-anthropic` actions under Management events.